Buffer's plugin for Claude provides three tools for the account and its channels and three more for ideas. Buffer is a social media planning tool in which ideas are saved to an Ideas board before they become posts. The account and channel tools are:

```
get_account
get_channel
list_channels
```

The idea tools are:

```
create_idea
list_ideas
list_idea_groups
```

Both sets are part of the tool list published on Buffer's Claude Marketplace page.